**Why is Haiku 4.5 traffic showing up on our gateway when everyone picked a different model for their sessions?**

Those are most likely background requests. Claude Code 2.1.295, released October 8, 2026, made background requests behind a Claude apps gateway use Haiku 4.5 in place of the session's model. The change covered background requests specifically, so seeing Haiku 4.5 there doesn't mean anyone switched models. There is one exception to know about: where the gateway does not serve Haiku 4.5, Claude Code falls back to the session's model for those background requests.